**Annotated prompt: Claude content moderation with defined categories (Python)**

Listing category names is the basic way to tell Claude what to moderate. For complex cases, an advanced strategy beyond standard prompt engineering is to supply a definition and related phrases for every category. The prompt below comes from Anthropic's `moderate_message_with_definitions` example for the Claude API, where `message` is the user text and `unsafe_category_definitions` maps each category name to its definition.

```python
unsafe_category_str = "\n".join(
    f"{category}: {definition}"
    for category, definition in unsafe_category_definitions.items()
)

assessment_prompt = f"""Determine whether the following message warrants moderation, based on the unsafe categories outlined below.

Message:
<message>{message}</message>

Unsafe Categories and Their Definitions:
<categories>
{unsafe_category_str}
</categories>

It's important that you remember all unsafe categories and their definitions.

Respond with ONLY a JSON object, using the format below:
{{
  "violation": <Boolean field denoting whether the message should be moderated>,
  "categories": [Comma-separated list of violated categories],
  "explanation": [Optional. Only include if there is a violation.]
}}
Do not include markdown formatting or code fences in your response."""
```

1. **The join.** The mapping takes the place of a plain `unsafe_categories` collection. Each entry becomes `name: definition`, so Claude receives both.
2. **The tags.** User text sits in `<message>` tags and the policy sits in `<categories>` tags.
3. **The reminder.** One sentence asks Claude to remember all categories and their definitions. The example defines twelve: Violent Crimes, Non-Violent Crimes, Sex Crimes, Child Exploitation, Sexual Content, Self-Harm, Hate, Indiscriminate Weapons, Conspiracy Theories, Privacy, Intellectual Property and Specialized Advice.
4. **The output format.** The reply must be ONLY a JSON object with a Boolean `violation`, a list of violated `categories`, and an `explanation` that appears only for a violation.
5. **The last line.** Markdown formatting and code fences are ruled out.